**What has to finish before the server starts**

On the first day of a wine-cellar inventory project, a developer launches the agent's local stack and waits. The server never appears, and it is unclear what it could be waiting for.

The Docker Compose stack of self-hosted Claude Managed Agents, which is for development and not production, has a startup order. A one-time container called `migrate` creates the database tables, and it must exit with status `0` before the server starts. An exited `migrate` container is therefore normal, provided that its status is `0`. If it is still running or ended with another status, the server does not start.

The place to look is that container's own log:

```bash
docker compose logs migrate
```

Run this first whenever the server never comes up.